**What counts as "done" for a Kubernetes change to a Claude Enterprise MCP tunnel? I'd like a hard criterion for our runbook.**

Use two conditions, and require both: no old pod is left, and each new pod is Ready. For these pods, Ready means connected to Anthropic. You can check both with:

```bash
kubectl -n mcp-tunnel get pods -l app.kubernetes.io/component=gateway
```

Your runbook should also treat a stalled rollout as urgent. When the new pods don't become Ready, the remaining old pods keep serving only until they restart, so working tool calls at that moment don't mean the problem can wait. Correct whatever stalled the rollout immediately.